A user asks a follow-up question after a turn in which one Claude model refused and a different one finished the answer. The follow-up request needs two things carried forward. One is the set of complete content blocks from that turn, `fallback` block included, in their received form. The other is the beta header of the Claude API's Resumable Messages feature, whose value is `resumption-2026-10-08` and which stays on requests made after a fallback.